**We set a per-task cost cap for our Claude latency search, and one configuration came in very slightly over. Is it disqualified? Also, do I check the cap lever by lever?**

On the second point, no: in a measured latency search, which weighs many changes on an eval, the cost limit per task is applied to whole configurations, a configuration being a combination of model, effort and thinking.

On the first, it depends on the noise. A cost per task that falls within the noise of the limit counts as within the limit, so a slight overage of that size does not disqualify it. Read "no more than today's cost" the same way: a cost within the noise of today's figure qualifies.